**Keeping generated and vendored code away from Claude Code**

In a large codebase, dependencies and build output can add file reads unrelated to the task. Anything listed in `.gitignore`, like `node_modules/`, `dist/`, or `build/`, is left out of Claude Code's content search results by default. Committed generated code or a vendored SDK is checked in, so it needs a separate block. To stop Claude from opening such files, add `Read` deny rules to the `permissions.deny` setting, for example:

```json
{"permissions": {"deny": ["Read(./**/vendor/**/*)"]}}
```